Priya leads an IT team that adopted Claude last year. Her director asks whether there is one place to find outside vendors' tools that work alongside it, and whether the selection is big enough to be worth a look.

The place is Claude Marketplace, where teams find partner tools and services to help them get more from Claude. On November 4, 2026, Anthropic announced a batch of new agents and products there. The additions cover four areas: security, developer infrastructure, creative work and productivity. With them, Anthropic said, the marketplace had over 25 partner agents and products.

Priya can report that figure of over 25 as the count on the announcement date. To see what fits her team, she can browse all agents and products on Claude Marketplace and request to buy from any listing.